Two decisions belong before a scientist hands any work to an AI: how the collaboration will run, and which data the scientist is comfortable letting the AI see. Settling these early produces a set of personal rules for sharing, along with a grasp of the different ways to work with an AI. This is the opening advice of AI Fluency for Scientists, a beta Claude Academy course, under the heading "Lay the groundwork."